The first draft of a return route in a survey-analysis app grabs one value from the URL and heads straight to the token exchange. A reviewer asks what else arrives and what should be verified.

Once a person approves a Claude Platform OAuth request (beta, subject to change), `auth.claude.com` redirects the browser to the app's `redirect_uri` with three query parameters:

| Parameter | What the app does |
| --- | --- |
| `code` | Exchanges this authorization code at `https://auth.claude.com/v1/oauth/token` |
| `state` | Checks that it matches the value the app sent |
| `iss` | Checks that it's present and equals `https://identity.anthropic.com/users` |

The developer stores the expected `iss` as its own constant, because it differs from the endpoints' host and can't be derived from `auth.claude.com`. The route now stops when `state` differs or when `iss` is missing or different.